**Matching a task to its tool permission in Claude Code Action**

When a GitHub workflow needs Claude to change files, the permission to grant is `Read,Write,Edit`, and Git work calls for `Bash(git:*)`. Leaving feedback on a pull request takes one of two others: a PR comment uses `Bash(gh pr comment:*)`, while an inline comment uses `mcp__github_inline_comment__create_inline_comment`. These four make up the "Common Tool Permissions" list in the Claude Code Action solutions guide. The guide's security review workflow allows both commenting tools, along with `gh pr diff`:

```yaml
claude_args: |
  --allowedTools "mcp__github_inline_comment__create_inline_comment,Bash(gh pr comment:*),Bash(gh pr diff:*)"
```